**My claude.ai skills now show up with an `anthropic-skills:` prefix in Claude Code cloud sessions. I think the short names still work, though. True?**

True, with one condition. Claude Code 2.1.269 changed skills synced from claude.ai in cloud sessions to be named in this form:

```
anthropic-skills:<name>
```

Here `<name>` is the skill's own name, and the format matches the naming in Claude Desktop. The bare name, meaning the skill's name without the `anthropic-skills:` prefix, still works when nothing else uses it. That guarantee doesn't extend to a bare name that something else also uses, and in that case the prefixed form is the synced skill's full name.